**`run_eval(dataset)`**

`run_eval` is the Python function that runs a whole prompt evaluation in Claude Academy's course on Claude with Google Cloud's Vertex AI. It loops over the test cases in `dataset`, calls `run_test_case` (which returns a dictionary containing a grader's "score") on each, and averages the scores with `mean` from the `statistics` module. The printed average is an objective metric of the prompt's performance and a concrete number to focus on improving.

```python
from statistics import mean

def run_eval(dataset):
    results = []
    for test_case in dataset:
        result = run_test_case(test_case)
        results.append(result)
    
    average_score = mean([result["score"] for result in results])
    print(f"Average score: {average_score}")
    
    return results
```